The `error` field of a `pending` CMEK (customer-managed encryption key) region status explains why the latest validation attempt failed. It is `null` when no attempt has failed. The field belongs to `BetaGoogleManagedCMEKRegionPending` in the Claude API's beta Google-managed data controls for Claude on Google Cloud's Agent Platform.

```json
{
  "type": "pending",
  "effective_external_key_id": null,
  "error": null
}
```